The MCP Apps Working Group defines, evolves and maintains MCP Apps, the official extension for interactive user interfaces over the Model Context Protocol (MCP). The group held its first meeting on 2025-12-17. Its initial charter was dated 2026-05-21, which means that the group had first met about five months before that charter was recorded.